**A shell that has not noticed the Claude Code install**

A terminal that was already open during the Claude Code installation does not yet know about the PATH entry that the installer created for the `claude` command. Refreshing the shell solves this. Starting a new terminal works, as does running `source ~/.zshrc` or `source ~/.bashrc` in the existing one, while Windows users close PowerShell and launch it again. Until the shell is refreshed, typing `claude` returns `claude: command not found`.